**Advice Column: Reviving a Shelved Automation Project**

*Our old internal tool labels incoming forms with `claude-3-5-haiku-20241022`, and some scripts mention `claude-3-haiku-20240307` and `claude-2.1`. A half-finished branch for Claude Haiku 4.5 adds computer use. We call the Claude API. Where do we restart?*

None of those three IDs works on the Claude API any longer. Claude Haiku 3.5 retired on Feb 19, 2026, and Claude Haiku 3 followed on Apr 20, 2026. Claude 2.1 went on Jul 21, 2025, the same day as Claude 2.0 (`claude-2.0`). The dates also hold on Claude Platform on AWS, Microsoft Foundry and Claude Models on Google Cloud (Anthropic managed), but Amazon Bedrock and Claude Models on Google Cloud (Google managed) set their own.

Labeling forms is classification, which suits Claude Haiku 5.5. That model is the successor to Claude Haiku 4.5 and the default Haiku, built to be quick and inexpensive for high-volume, latency-sensitive jobs.

Your Claude Haiku 4.5 branch needs an inspection before you point it at Claude Haiku 5.5:

1. **Prefill.** If the branch starts the assistant's answer for it to force a label format, the request will fail with a 400.
2. **Sampling parameters.** Non-default values also return a 400. On API version `2026-10-21`, no value at all is accepted.
3. **Computer use.** On the Claude API, as on Google Cloud, it requires the `computer_toolset_20260801` toolset.
4. **History edits.** Changing earlier turns invalidates the thinking blocks that you replay, under what is called preserved thinking.

Claude Haiku 4.5 is still served, so the branch can keep running on it while you make these fixes.